**Q: From what I understand, allowing a host on a Claude Tag Bundle opens only read-style HTTP methods unless I say otherwise. Have I got that right, and are there other catches?**

You have it right. With Create Bundle Domain (`POST /v1/organizations/claude_tag/bundles/{bundle_id}/domains`) in Anthropic's beta Organization API, allowing a named host covers only `GET`, `HEAD`, and `OPTIONS` by default. It also stops other methods that only the environment allowed, so an allow can narrow what sessions could do before.

Blocks have a catch too: a Bundle attached closer to the Slack channel can override a block. On retries, the request can be sent again after a timeout or a 5xx error, and it returns 409 if the Bundle Domain was already stored.